# Thinking across the Claude Opus line, version by version

The Claude Messages API has two thinking mechanisms, and either can help Claude with very hard tasks. Manual extended thinking, the legacy one, is written `thinking: {"type": "enabled", "budget_tokens": N}`. Adaptive thinking, `thinking: {"type": "adaptive"}`, leaves it to Claude to determine when and how much to think. Each model also falls into one of three groups: thinking is off by default, on by default, or always on. The Opus models illustrate all three.

| Model | ID | With `thinking` omitted | Modes and controls |
| --- | --- | --- | --- |
| Claude Opus 4.5 | `claude-opus-4-5-20251101` | No thinking | Manual only |
| Claude Opus 4.6 | `claude-opus-4-6` | No thinking | Adaptive or manual |
| Claude Opus 4.7 | `claude-opus-4-7` | No thinking | Adaptive only |
| Claude Opus 4.8 | `claude-opus-4-8` | No thinking | Adaptive only |
| Claude Opus 5 | `claude-opus-5` | Adaptive | `{"type": "disabled"}` turns it off at `high` effort or below |
| Claude Opus 5.5 | `claude-opus-5-5` | Adaptive | Can't be turned off |
| Claude Opus 5.6 | `claude-opus-5-6` | Adaptive | Can't be turned off |

Three boundaries stand out in the table.

The first lies between 4.5 and 4.6. Claude Opus 4.5, which is deprecated on Anthropic-operated platforms, has manual thinking only, while Claude Opus 4.6 accepts both mechanisms, as does Claude Sonnet 4.6 (`claude-sonnet-4-6`).

The second lies between 4.6 and 4.7. On Claude 4.7 and later models, `type: enabled` with a `budget_tokens` value is unsupported and returns a 400 error.

The third concerns the default. The Opus 4.x models think only when the request sets `thinking`. Claude Opus 5 uses adaptive thinking unless told otherwise, and Claude Opus 5.5 and 5.6 keep it on permanently, like Claude Sonnet 5.6 (`claude-sonnet-5-6`).